**Two engineers here disagree. One says compaction cut her Claude API bill, the other saw nothing. Who's right?**

Possibly both, since context lifecycle levers pay only on a session long enough to need them. Anthropic saw the same split on an earlier Claude model without preserved thinking. On a 20-issue triage run, compaction, context editing and pruning saved little or nothing, and context editing raised the cost. On the long run, compaction saved 32% and pruning 39%. Pruning there meant the agent's own code shortening old search results; avoid it on models with preserved thinking, such as Claude Opus 5.5, where editing an earlier turn can cause a 400 error. Compare how long each engineer's sessions run.